`APIResponse` and `AsyncAPIResponse` are the return types of methods called through `.with_raw_response`, the raw HTTP access property of the Anthropic Python SDK. The synchronous client produces `APIResponse`, whose `.http_response` attribute contains the `httpx2.Response` (`httpx2` is the library the SDK sends requests with). The async client produces `AsyncAPIResponse`, and there `.parse()`, `.read()`, `.text()`, and `.json()` must all be awaited.